A tutoring startup wants a quarterly chart of its Claude spending, and the developer's plan is one request covering all three months. That plan doesn't fit the range limits of Claude Platform's Usage and Cost Analytics API (beta), the endpoints `GET /v1/organizations/analytics/usage` and `GET /v1/organizations/analytics/cost`.

One request spans at most 31 days. With `1m` (one-minute) time buckets, the maximum shrinks to 24 hours. Longer ranges have to be split, so the quarter becomes three requests, one per calendar month, combined in the startup's own code. A week at one-minute detail takes seven requests.

The start of each range has rules too. `starting_at` is required on both endpoints, and its value must satisfy two conditions: on or after 2026-01-01, and within the last 456 days. The developer should check the quarter's first day against both before building the chart.